A prompt that exceeds 200k tokens doesn't fit in the context window of Claude Haiku 4.5, and that model's output stops at 64k tokens. The Haiku model that lifts both ceilings is Claude Haiku 5.5, which takes up to 1M tokens of context and produces up to 128k tokens of output. Developers budgeting for it should account for long context pricing, because Claude Haiku 5.5 charges higher prices for long prompts.